Getting Crossbeam data into another system starts with choosing among four access methods: the REST API, Webhooks/Signals, the MCP server, or the in-app AI Chat. A user who asks Claude "how do I get Crossbeam data into X" can have that choice made for them, along with pointers to the relevant documentation and scopes, by the `crossbeam-api-guide` skill, which ships in the Crossbeam Skills plugin.